**A flat agent object with one nested geography key**

The agent object in Claude Managed Agents is flat, with `name`, `model`, `system` and `tools` as top-level fields, so the geography setting might seem to belong next to them. Habit from the Claude Messages API points the same way, since there the setting sits at the top level of the request. Managed Agents takes it only one level down, inside `model`, under the key `inference_geo`:

```json
{"id": "claude-opus-5-6", "inference_geo": "us"}
```